At a manufacturing firm, Claude Code answers coding questions normally over Amazon Bedrock, but every attempt to have it read a web page fails. The IT administrator, Beatriz, had blocked `api.anthropic.com` at the firewall on the assumption that a Bedrock setup would never need it.

The failures come from the WebFetch domain safety check. Before fetching a URL, Claude Code's WebFetch tool sends the hostname to `api.anthropic.com` for comparison with Anthropic's safety blocklist, and it does this regardless of model provider. When the network blocks that domain, WebFetch requests fail until one of two fixes is made. Beatriz can allowlist `api.anthropic.com`, or she can disable the check in settings:

```json
{ "skipWebFetchPreflight": true }
```

Setting `CLAUDE_CODE_DISABLE_NONESSENTIAL_TRAFFIC` does not help, since it has no effect on this check. With the check disabled, WebFetch attempts any URL without consulting the blocklist, so `WebFetch` permission rules are needed if she wants to restrict domains.